A bootcamp instructor prepares a classroom image on his laptop with Docker Desktop. The step that installs Claude Code hangs, which puzzles him because the laptop itself has memory to spare. The laptop's total is not the number that counts. Build containers share the memory allocated to the Docker Desktop virtual machine, so that allocation is what his build has to work with.

To give the Claude Code install more room, he opens **Settings > Resources** in Docker Desktop, raises the memory limit, and reruns the build. This fix applies to Docker Desktop. The other remedy for a Claude Code install that hangs in Docker is placing `WORKDIR /tmp` in the Dockerfile before `RUN curl -fsSL https://claude.ai/install.sh | bash`.